Wen, a platform lead, wants his team's hour-long jobs to run without blocking, and he assumes every app that speaks the Model Context Protocol can already handle that. The feature he has in mind is MCP Tasks, and it is an extension to the core MCP specification, so the assumption doesn't hold. Host support varies by client, and tasks require explicit opt-in from both client and server.

The opt-in uses the standard MCP extension negotiation mechanism. Clients declare `io.modelcontextprotocol/tasks` in the `extensions` field of the `io.modelcontextprotocol/clientCapabilities` they send in each request's `_meta`, and servers advertise it in the capabilities returned by `server/discover`. Wen should confirm support in each client his team uses. The full specification is in the ext-tasks repository at https://github.com/modelcontextprotocol/ext-tasks.